The Infor plugin's marketplace listing names four corrective actions that Claude can take in Infor M3. Claude can create orders, release purchase orders, confirm shipments and adjust inventory. The listing presents these as the steps that follow once Claude has traced how a purchasing or production issue affects dependent orders.